A code-based estimate is how Claude API cost gets profiled when the Usage and Cost Analytics API cannot supply real numbers. Two conditions call for it. One is that no credential for those reports is available, as with individual accounts, which have none. The other is that the traffic runs on a cloud platform that the reports do not cover. The method is to read the application's request-building code; measuring through the reports remains the preferred route when access allows.